**Q:** I'm writing the handler for idle threads in Claude Managed Agents with async tools. What are the branches?

**A:** Under async tools (beta, header `managed-agents-2026-04-01`), plan for three situations:

1. **`requires_action`:** A call waits on you, and nothing else can continue without an answer. The `stop_reason.event_ids` array names every call that waits on you at that moment, so handle all of its entries, not just the first.
2. **`end_turn`:** Either the agent waits with no script open and nothing left to read, or you interrupted it.
3. **A stop, such as the budget:** A thread can also go idle after one of these.

A waiting call alone doesn't produce `requires_action`. The thread stays `running` while a script computes or the server runs another call.